**Finding out which endpoints a gateway exposes**

To learn how a deployed Claude apps gateway handles model discovery, telemetry, inference, SSO sign-in, and managed settings delivery for Claude Code clients, ask the gateway itself. It publishes a description of those endpoints, with the caveat that compatibility is not promised forever, though breaking changes get advance notice. With an example hostname, the request looks like this:

```bash
curl https://claude-gateway.internal.example.com/protocol
```

The route being called is `GET /protocol`.